**`GET /files` in Google Drive API v3**

`GET /files` lists and searches files. Its parameters are `q`, `fields`, `orderBy`, `pageSize`, `pageToken`, `corpora`, `driveId`, `includeItemsFromAllDrives`, `supportsAllDrives` and `spaces`. Two of them take fixed values:

```
corpora: user | drive | allDrives | domain
spaces:  drive | appDataFolder
```

According to the google-drive-api skill's reference (google-drive plugin, anthropics/claude-tag-plugins), `pageSize` is at most 100, and larger values are clamped.